Devon, a backend engineer at a bookshop, wrote one helper that turns text into vectors. He calls it with identical settings for catalog entries and for shoppers' questions, and he wonders whether the two should be treated alike.

In the Claude Cookbook recipe "Retrieval-augmented generation using Pinecone" (February 18, 2024, Python), they share a model but not an input type. Both are embedded, meaning converted to vectors, with Voyage AI's voyage-2 model through the client `vo = voyageai.Client(api_key=VOYAGE_API_KEY)`. The `input_type` argument is what changes:

```python
# product descriptions stored in the Pinecone index
res = vo.embed(descriptions_batch, model="voyage-2", input_type="document")

# the user's question at search time
question_embed = vo.embed([USER_QUESTION], model="voyage-2", input_type="query")
```

To follow the recipe, Devon keeps `model="voyage-2"` in both places, passes `"document"` for stored text and `"query"` for questions, and wraps a single question in a list.